Monitoring an environment's work queue takes less access than pulling work from it on Claude Models on Google Cloud (Anthropic managed). A script that reads the environment, the queue at `GET /v1/environments/{environment_id}/work`, the statistics at `/work/stats` or a single item at `/work/{work_id}` needs nothing beyond `environments.get`, so the Viewer IAM role (`roles/claude.viewer`) works for it. Polling is the exception: despite its GET method, `GET /v1/environments/{environment_id}/work/poll` is authorized by `environments.processWork`, a permission that Viewer lacks.